`could not connect to Postgres at boot, attempt 1 of 3` is a Claude apps gateway log line. With any reason other than `remaining connection slots are reserved`, it means the database wasn't reachable yet when the gateway started. No action is needed if the gateway goes on to finish booting. If it exits with `could not connect to Postgres`, check `store.postgres_url`, including that it names one host, and check the network path to the database. Attempts that time out rather than being refused call for a higher `store.connect_timeout_seconds`.